`market-researcher` is a Claude Managed Agent template in the equity-research vertical of Anthropic's `anthropics/financial-services` repository. Given a sector or theme, it produces an overview, a landscape, peer comps and a shortlist of ideas. The steering event that directs its session reads:

```
Primer: <sector or theme>, angle: <text>
```

Its three leaf workers, the subagents it delegates to, are sector-reader, comps-spreader and note-writer. The `Write` tool belongs to note-writer and to neither of the other two.